Regions marked "In-region only" for Claude in Amazon Bedrock support direct single-region routing, with no inference profile (the Amazon Bedrock mechanism for routing across a geography's regions). Seven regions carry the mark for the Messages API: `us-east-1` (N. Virginia), `us-east-2` (Ohio), `us-west-2` (Oregon), `eu-north-1` (Stockholm), `eu-west-1` (Ireland), `ap-northeast-1` (Tokyo), and `ap-southeast-4` (Melbourne).